**`@beta_tool` replaces the tool definition dict (Python)**

`@beta_tool`, imported from the `anthropic` package, is the decorator that prepares a Python function for the beta tool runner, the SDK helper that executes Claude's tool loop. It makes the function runnable as a tool and derives the input schema from the signature. No dict with `name`, `description` and `input_schema` is written. The decorated function goes straight into the runner's `tools` argument, as in `tools=[list_calendar_events]`.

```python
import json
from anthropic import beta_tool


@beta_tool
def list_calendar_events(date: str) -> str:
    """List all calendar events on a given date.

    Args:
        date: Date in YYYY-MM-DD format.
    """
    return json.dumps({"events": []})
```